A customer's teams may work across several Anthropic organizations, some covered by Anthropic's Business Associate Agreement (BAA) and some not. Keeping protected health information (PHI) in the right place is then the customer's job: PHI may go only through configurations that the BAA covers, known as Eligible Services. Those services must also be set up as described in the Implementation Guide for HIPAA Entities.